**Silent server-tool throttling and how to spot it**

Silent server-tool throttling is what happens when a Messages API agentic search run exhausts its server-tool rate limits and no exception is raised. It is a possible cause of a benchmark score that comes in unexpectedly low. The check is to read the run transcript for code-execution cells that print `rate_limit_error` or `too_many_requests`. In the Claude Cookbook's Python harness, `sample()` runs one question and returns a dictionary whose `transcript` entry holds a summary of each turn:

```python
for line in result["transcript"]:
    print(line + "\n")
```